**How did the early Claude Design prototype produce things that looked like Anthropic's brand rather than something generic?**

Nate Parrott, the Anthropic product designer who built it, put the brand into prompts. Once he had Claude generating HTML in a chat-and-output interface, he spent a while distilling the essence of Anthropic's brand: the fonts, colors, assets and principles that the company's products use. With that in place, a prompt typed into the tool produced output compliant with the Anthropic brand guide. His reasoning was that raw HTML generation was useful but not sufficient, since product design is driven by applying what you know about the product and brand you work on. He packaged all of this into a small internal prototype and shared it with his team.